Renaming the environment variable that an agent's CLI reads, say from `NOTION_API_KEY` to `NOTION_TOKEN`, cannot be done by editing the stored secret in Claude Managed Agents (beta). The developer archives the old vault credential and creates a fresh one under the new name. Moving a token to another MCP server address takes the same route. The reason is that the variable name (`secret_name`) and the server address (`mcp_server_url`) serve as credential keys within a vault, and neither can be changed after creation.